**What `allowAllClaudeAiMcps` covers**

With `"allowAllClaudeAiMcps": true` in managed settings, Claude Code loads the same claude.ai connectors it would load if `managed-mcp.json`, the administrator's exclusive MCP server file, weren't deployed. Allowlists and denylists continue to apply to those connectors, so `deniedMcpServers` can block specific ones. The setting's reach ends at the claude.ai connectors Claude Code fetches itself. MCP servers provided by plugins stay suppressed.